**Q: Does Claude Code log which admin policy a session ended up with? Only at launch, or later too?**

The OpenTelemetry event `claude_code.managed_settings_resolved`, available in Claude Code v2.1.274 or later, records the managed settings a session resolved. It fires on three occasions: once when the session starts, again if the managed settings or the policy helper's state changes mid-session, and when Claude Code refuses to start or ends the session for one of the reasons listed in the `error.type` attribute. The `managed_settings.trigger` attribute labels these `"startup"`, `"change"`, and `"refused"`.

There is one exception to plan around. For an interactive session in a folder the user hasn't trusted, Claude Code doesn't export the refusal event.